**Q: We picked Customer use for a mixed-traffic organization, and the Verification Portal offers a separate Internal use organization. If we link one we already own, can we unlink it later?**

No. Customer use was the right answer for Enterprise Frontier Safeguards (EFS, in beta), since that is the choice when one organization carries both your team's traffic and traffic from people outside your business. The portal can then create a new **Internal use** organization or link an existing one. Both routes link the two organizations, and that link can't be undone, so choose the existing organization carefully. Once the second organization is in place, move your internal traffic to it. One caution applies to companies with both a Business Associate Agreement and Legacy Zero Data Retention: don't link the current organization from another organization.